# How to Read the Code of riv2025-long-horizon-coding-agent-demo

This archived Anthropic repository, built for the AWS re:Invent 2025 demo and no longer maintained, runs a coding agent in an AWS Bedrock AgentCore container. These steps follow its startup path and the first four entries of its onboarding guide's reading list.

**Step 1: Find the launch command.** The CMD in the `Dockerfile` copies the prompts and the scaffold template (a pre-configured React and Vite starter) to the workspace and then runs:

```
opentelemetry-instrument python bedrock_entrypoint.py
```

Keep the `opentelemetry-instrument` wrapper. Without it, AWS Distro for OpenTelemetry (ADOT) does not capture Python `logging` output, and you get no CloudWatch logs.

**Step 2: Open `bedrock_entrypoint.py`.** The guide puts this orchestrator first. Trace how it fetches the GitHub token from AWS Secrets Manager, clones the harness repo, sets up SSH and installs the post-commit git hook.

**Step 3: Work through `claude_code.py`.** About 2000 lines hold the session loop, the state machine and message construction. The file loads `BUILD_PLAN.md` and the system prompts, sends Claude the initial message via the Claude Agent SDK, and runs an async loop over tool calls. Look for `read_agent_state()` and `write_agent_state()`, which manage transitions among the five states kept in `agent_state.json`: `continuous`, `run_once`, `run_cleanup`, `pause` and `terminated`.

**Step 4: Study `src/security.py`.** It is the enforcement layer, and the guide says to understand it before touching anything else.

**Step 5: Finish with `src/config.py`.** Its constants cover the model default, ports, bash command allowlists and blocked patterns.